# Troubleshooting: agent findings that are hard to triage

**Symptom.** A Claude monitoring agent, set up as in Stage 6 (Maintain) of the AI-native SDLC playbook, reports control-band breaches (readings outside a metric's normal range), but its write-ups are hard for the service owner to act on.

**Check the format.** The finding should be an `intent.md` in the format a person would use in Stage 1 (Plan). The playbook's example opens with a title and an author and status line, `Author: monitoring agent (status_5xx_rate, 3 sigma). Status: draft.`, then has these sections: Problem, Proposed outcome, Affected users and systems, Constraints, Action already taken, and Open questions.

**Check the evidence.** A useful Problem section names concrete things. In the example it gives three: a 5xx rate of 1.9% against a 30-day mean of 0.2%, release `4f2c9e1` going out at 13:52 ahead of the 14:00 reading, and the code change of `CACHE_SECONDS` in `StatusPanel.tsx` from 60 to 0.

**Check where limits come from.** The example agent attributes each limit to a repository file. The claims-core ceiling of 50 requests a second is cited to `CLAUDE.md`, and the Constraints section cites the panel's `spec.md` for status being allowed up to 60 seconds old.

**Check the timing.** The loop's leading indicator is the time between the breach and an `intent.md` appearing in the triage queue, judged against how long it once took to get from incident to post-mortem action. The detection script's log holds the breach timestamp and the incident's tier, so the starting point of that interval is already recorded.